**I'm new to the Claude Agent SDK and keep pasting our coding style rules into every prompt. Is there a better place for them?**

Put them in a `CLAUDE.md` file. It is the feature meant for project conventions that your agent should always follow, and `settingSources: ["project"]` loads it automatically. Save the file as `CLAUDE.md` or `.claude/CLAUDE.md` in the working directory, and the SDK brings it into context at session start:

```typescript
import { query } from "@anthropic-ai/claude-agent-sdk";

for await (const message of query({
  prompt: "Help me refactor the auth module",
  options: { settingSources: ["project"] }
})) {
  if (message.type === "result" && message.subtype === "success") {
    console.log(message.result);
  }
}
```

In Python the option is `setting_sources=["project"]`. If you pass an explicit list without `"project"`, the project `CLAUDE.md` isn't loaded.